An events coordinator has a spreadsheet of prospective sponsors that holds nothing but company names. She needs to know who runs each company, how it is funded and how to reach it, and looking up each row by hand would take days. The `parallel-data-enrichment` skill in the Parallel plugin for Claude does bulk data enrichment, which means adding web-sourced fields to an existing list. Its description gives CEO names, funding and contact info as examples of those fields, and says that the lists can be of companies, people or products. The skill is used to enrich CSV files or inline data, so she can save the spreadsheet as a CSV file or supply the names inline. The description also states that the skill supports multi-turn use.